**Q: I keep seeing references to a "2026 Agentic Coding Trends Report." What is it, and who wrote it?**

Anthropic wrote it and published it as a guide on claude.com. The 2026 Agentic Coding Trends Report identifies eight trends that Anthropic predicts will define agentic coding in 2026, that is, software development carried out with AI coding agents. The report says its predictions were inspired by Anthropic's own experiences working with customers. The eight trends are therefore Anthropic's forecasts about the year 2026, drawn from that customer work, and they should be read as predictions. The guide is listed as a 25-minute read.